**The worker's token and memory stores**

The worker's token on a self-hosted Claude Managed Agents server can write to memory stores for up to an hour after its agent is paused. An agent `status.type` of `paused` doesn't mean that the writes have stopped. Two actions respond to this: carry out all the steps to stop the sandbox, and audit the memory changes.